**What does the videosdk-linux-qt-quickstart project for the Zoom Video SDK give me, and which classes should I read first?**

According to the Zoom plugin's video-sdk/linux skill, the template provides a cross-platform GUI for Qt6 and Qt5. It renders video with QPainter and QImage, converts YUV to RGB following ITU-R BT.601, and plays audio through ALSA. It also includes selection of camera, microphone and speaker, plus a session management UI.

Five components are listed as key. `QtMainWindow` is the main window with the controls, `QtVideoWidget` is the widget that displays video, and `QtVideoRenderer` holds the rendering logic. `QtPreviewVideoHandler` deals with the preview of your own video, while `QtRemoteVideoHandler` handles remote video streams.